**When the message history changes under an agent**

An agent framework might rewrite earlier turns of a conversation. Since Claude API prompt caching is a prefix match, such an edit invalidates every breakpoint at or after the changed position. The large instructions that all requests share can still be served from cache if they have a read point of their own, located before `messages` begins. That read point comes from an explicit breakpoint: `cache_control` on the closing block of the static system prefix.

```json
"system": [
  {"type": "text", "text": "<shared operating rules>", "cache_control": {"type": "ephemeral"}}
]
```